**Making specialized knowledge reusable for an agent**

A team may have a legal review process, a data analysis pipeline or rules for presentation formatting that it wants an AI agent to apply. Writing that specialist knowledge down once as instructions and resources lets the agent use it again whenever the work comes up. This benefit is called domain expertise, and it is one of the things the open Agent Skills format provides.